**Handoff note to the developer building our Inference hooks server**

You are taking over the engineering half of Inference hooks, a Claude Enterprise feature that sends governed prompts to an outside service for a verdict before Claude acts on them. That outside service is the AI security server, an HTTPS endpoint run by the organization or its security vendor. Building it is what "developing an integration" means here.

Think of your code as the party that gets called. Anthropic opens the connection: after a user submits a prompt and before inference runs, it sends your endpoint an HTTPS `POST` carrying the conversation transcript, then waits. The verdict timeout is configurable and defaults to 5 seconds.

Plan your study around four subjects:

- **Request and verdict schemas:** what arrives and what you send back, including the `deny_reason` field that the user sees on a denial.
- **Signature verification:** once the organization generates its signing secret, requests are signed according to the Standard Webhooks specification, so you can confirm that they came from Anthropic.
- **Operational semantics:** how the hook behaves in operation.
- **Integration patterns:** how the server fits with other systems.

Your server rules in real time on two sorts of item. One is a governed request, meaning an inference request behind a user's conversation or session. The other is an uploaded file that a file check (beta) covers, when **Check files** is on. For both, the answer is `allow` or `deny`, and rewriting or redacting a prompt is not supported.

One dependency sits outside your code. Inference hooks have to be allowed for the organization as part of configuration, along with setting up the server. That work needs the `organization:manage` permission in claude.ai, which only the Owner and Primary owner roles hold.